**Short log lines without shortening the result (Python)**

An audit log can hold a preview of each command's output while the caller still receives all of it. A Python application running Claude's bash tool commands gets this by slicing only the logged copy to 200 characters and returning the untouched variable. The command itself is logged before it runs, and each entry carries a time from `%(asctime)s`. The wrapper is `execute_and_log`, where `session` is the persistent bash session:

```python
import logging

logging.basicConfig(level=logging.INFO, format="%(asctime)s %(message)s")


def execute_and_log(session, command):
    logging.info("command=%r", command)
    output = session.execute_command(command)
    logging.info("output=%r", output[:200])
    return output
```